**Q: The commerce-agents retail demo runs on JSON fixtures in `data/`, right? I'd like to know which file feeds which side.**

Right. In the anthropics/commerce-agents retail example, five files in `data/` feed the storefront: `catalog.json`, `users.json`, `orders.json`, `policies.json` and `memory-seed.json`. Four feed the merchant portal: `merchant_metrics.json`, `merchant_inventory.json`, `merchant_campaigns.json` and `merchant_messages.json`. Four sample products come with options: a mattress by size, a pillowcase set by size and color, a tinted moisturizer by shade and a weighted blanket by weight. The catalog authors their variants compactly, and the shared `demo_common` code derives the rest, as `docs/backends.md` describes.